Creating a skill in Claude Cowork without writing a skill file or a prompt is possible because Claude can do the building from a screen recording. A skill here is something Claude can run again to repeat a person's steps. The person supplies a demonstration of the task on screen, and Claude produces the skill from it. This route is the Cowork option named Record a skill.